**Where custom skills live in the Claude API**

*I want our deploy script to create custom agent skills. I assumed that'd be under `/v1/agents`, since "agent" is in the name. Correct?*

Skills have their own API. The Skills API is where custom agent skills are created and managed, and its endpoints are `POST /v1/skills` and `GET /v1/skills` on `https://api.anthropic.com`. Point your deploy script there.

The path you guessed belongs to the Agents API, which does a different job: `POST /v1/agents` and `GET /v1/agents` define reusable, versioned agent configurations for Claude Managed Agents. Their status differs too. The Agents API is in beta, with access going through beta headers, and the Skills API is not among the Claude API's beta APIs.